**Q: I'm new to this. After I tweak the controls in a page made by the Playground plugin, what kind of text do I get out, and do I have to rewrite it before using it?**

You get a prompt in ordinary language. Each playground, the interactive HTML explorer generated by the Playground plugin in the Claude marketplace, includes a prompt output. That output uses qualitative, human-readable language rather than raw value dumps, meaning it is written as a description instead of a bare listing of values. The plugin's listing says this makes the prompt ready to paste directly into Claude or other tools. A one-click copy button is provided for the prompt output, so you copy the text and paste it where you need it.